Employees at Canto who showed high usage during the company's Claude rollout got time with the chief executive, who asked what they were doing and tried with them to state the specific benefit of what they had built. The wins with great return on investment (ROI) or better outcomes were shown to the whole company. Behind this was a theme that "everyone's job description has changed, and that if we didn't each evolve, we wouldn't be competitive in the workforce of the future," in the words of CEO Wain Kellum.